A paralegal has been told by the help desk to remove the AI assistant from Word and add it back. She has months of conversations in it, so she starts copying them one by one into a separate document before she dares to click anything.

That copying is not needed for this step. Uninstalling and reinstalling the same Claude for M365 add-in leaves its stored data intact, including chat history. The data lives in browser storage that is keyed to the address the add-in is served from, `https://pivot.claude.ai`. The reinstalled add-in opens that same address and finds the same store.

Her caution would be right in a different case. If the help desk rebuilds or reimages the device, or wipes her profile, the data is destroyed, so it must be exported first. Anthropic does not back it up.